A Python application that gives Claude a tool and also wants to print text incrementally describes the tool with three fields (`name`, `description`, `input_schema`) and passes the list as `tools`. The Anthropic Python SDK method that takes it is the streaming helper `client.messages.stream()`, opened in a `with` block, shown here on `claude-opus-5`:

```python
client = anthropic.Anthropic()

weather_tool = {
    "name": "get_weather",
    "description": "Get the current weather in a given location",
    "input_schema": {
        "type": "object",
        "properties": {
            "location": {
                "type": "string",
                "description": "The city and state, e.g. San Francisco, CA",
            }
        },
        "required": ["location"],
    },
}

with client.messages.stream(
    model="claude-opus-5",
    max_tokens=1024,
    tools=[weather_tool],
    tool_choice={"type": "any"},
    messages=[{"role": "user", "content": "What is the weather like in Austin?"}],
) as stream:
    for text in stream.text_stream:
        print(text, end="", flush=True)
```